**Q: I've been cutting shorts by hand for years, and I never keep a first automatic cut as it is. If OpusClip makes clips for me in Claude, can I adjust them afterward and keep them sorted?**

You can do both. The OpusClip plugin for Claude, which turns long videos into short clips, lets you refine the edits after AI clipping. Its marketplace listing names three kinds of refinement: reframing a clip, auto-captions, and censoring sensitive moments. For sorting, the plugin lets you organize clips into collections, so that related clips sit together in a group. The listing presents editing and organizing as steps of the same chat workflow that begins with submitting a video file or YouTube URL.